**Code review: server values for self-hosted Claude Managed Agents on Kubernetes**

A teammate submitted this `cma-server-values.yaml` for a new install of the `cma-server` Helm chart, part of self-hosted Claude Managed Agents:

```yaml
release: 1.2.3
earlierNames: false
image:
  registry: us-docker.pkg.dev/my-project/cma
database:
  url: host=10.20.0.5 port=5432 user=cma_server dbname=cma_server sslmode=require require_auth=scram-sha-256
environments:
  - name: default
    namespace: cma
```

**`earlierNames`, `image.registry` and `environments`:** Approved. `false` is the value for a new install, the registry is the one that received the images, and `default` points to `cma`, the sandboxes' namespace.

**`database.url`, the host:** This chart applies the schema and runs two servers behind a Service in the namespace `cma-server`, but it does not run PostgreSQL. Neither does the `cma-sandboxes` chart. Please confirm that `10.20.0.5` is our own database, that it runs PostgreSQL 16 or later, and that the cluster can reach it.

**`database.url`, the user and database:** Both names must already exist. An administrator creates them with this SQL, replacing `...` with a password from `openssl rand -hex 32`:

```sql
CREATE ROLE cma_server LOGIN PASSWORD '...';
GRANT cma_server TO CURRENT_USER;
CREATE DATABASE cma_server OWNER cma_server;
```

**`require_auth`:** Keep it if our database stores passwords as SCRAM. Remove it otherwise.

**Who runs the install:** Choose someone with cluster-admin rights or the equivalent, because namespaces, Roles and a ClusterRoleBinding get created. Their machine needs `helm`, `kubectl`, `docker buildx`, `openssl` and the `ant` CLI, and the server needs a Claude API key for model calls unless we choose another inference provider.

**If it fails:** After an unsuccessful first `helm install`, remove that release with `helm uninstall` before trying again.